Anything weaker than SHA-256 is too weak for a certificate that you supply to a Claude Enterprise MCP tunnel. Checking only the root isn't enough, since the same minimum is set separately for the certificate authority (CA) certificate and for a server certificate that you issue. Each one needs SHA-256 or something stronger as its signature.